Jonas distributes a plugin through Claude Desktop whose hook formats code after each edit. He later tightened the rules for terminal users, and now the formatter no longer fires in the app's Code sessions.

His JSON on the Enterprise Admin Console's **Claude Code** page contains this:

```json
{
  "allowManagedHooksOnly": true
}
```

In Claude Desktop 19.56994.0 or later, that JSON's hooks and restrictions apply in Code sessions too. There, `allowManagedHooksOnly` and `disableAllHooks` also turn off the hooks of plugins delivered through Claude Desktop. To keep the formatter under `allowManagedHooksOnly`, Jonas adds the hook to the JSON itself.

A third setting produces a similar symptom. If `disableSideloadFlags` is `true` in the JSON, Code sessions start without the plugins delivered through Claude Desktop, so those plugins' hooks stop as well. Jonas checks all three settings before the next group updates.